**If we self-host Managed Agents, does that get us under both ZDR and HIPAA?**

It gets you one specific thing: self-hosted Managed Agents are eligible under legacy zero data retention (Legacy ZDR). That is the only exception. Otherwise Claude Managed Agents (`/v1/agents`, `/v1/sessions`, `/v1/environments`) is not eligible for ZDR, and the exception does not name Enterprise Frontier Safeguards ZDR (EFS ZDR, in beta).

HIPAA readiness has no such exception. Managed Agents is not HIPAA eligible, so protected health information should stay out of it. These ratings apply to all Managed Agents sub-features. Sessions are stateful resources, and their transcripts persist until you delete them.